A game developer, Sunniva, works from a Windows PC and uses Claude Desktop's SSH sessions on a Linux machine in her studio. A plugin that she installed herself from a marketplace has a hook that never runs in those sessions, because Desktop omits hooks from its copy of a plugin when either machine runs Windows.

She can get the hook running by installing the plugin remotely:

1. Open a terminal on the remote machine. If it can't find the `claude` command, install Claude Code on that machine first.
2. Install the plugin there, using the same plugin marketplace that she used on her PC.
3. Start a new session in Claude Desktop and check that the hook runs.

This route isn't for plugins from an organization, hooks that an organization relies on to block actions, or organizations that limit hooks. Those cases go to the administrator.